**Worked example: a pilot of Claude Desktop 3P with the Enterprise Admin Console**

Priya runs IT and wants a few colleagues to try Claude Desktop 3P, with its settings hosted by Anthropic in the Enterprise Admin Console.

She asks the company's Anthropic representative for the console and names herself Primary Owner. Anthropic creates a Claude Enterprise organization and emails her an invitation. The remaining setup needs the Owner or Primary Owner role, which she holds.

Since this is a pilot, she leaves the default **Invite only** setting alone, so nobody joins without her invitation. JIT or SCIM provisioning, which lets people join at first sign-in or syncs them from the directory, can wait for a wider rollout.

At claude.ai she switches to the new organization and opens **Organization settings > Desktop 3P > Connection**. She has no configuration file to import, so she picks the inference provider and how users authenticate to it, then clicks **Save changes**. Only now can she save the other settings pages.

With devices prepared, she rehearses onboarding on a test laptop before sending instructions to anyone. She opens Claude Desktop and signs in with her work email address. The app shows "Your organization's Claude settings have changed. Restart to apply them." and she clicks **Restart**. A colleague who belongs to another Claude organization might see **Switch and restart**, and would click that instead. The app asks her to sign in to the provider, and she does.

Finally she checks the result. The account menu at the bottom of the sidebar shows the organization's name, and **Settings > Privacy** names the provider.